The blurbs in a used-bookshop catalog are produced by Claude Sonnet 4.6 through an open-source wrapper. The shop owner wants them to keep their AI-generated marking. The developer glances at his own call, which passes only a prompt, and is ready to declare the job finished.

His call is not necessarily what reaches the Claude API. A framework or client library might add the sampling parameters `temperature`, `top_p`, or `top_k` on its own, even though the developer never wrote them. On Claude Opus 4.6, Claude Sonnet 4.6, Claude Opus 4.5, Claude Sonnet 4.5, Claude Haiku 4.5, and Claude Opus 3 (model access on request), a non-default value for any of them means the output might not carry Anthropic's text watermark. Because the shop needs that watermark, he inspects the request body that the wrapper actually sends, along with the wrapper's settings, and removes any of the three he finds.